**Q: What permissions does someone need to claim the API credits on our Claude Team plan? We haven't set up a Console org yet, either.**

The person claiming needs two roles, one on each side of the link. On the Claude plan, a Team claim requires a Primary Owner or an Owner; on Max or Ultra, it's the subscriber. In the Claude Console organization that will receive the credits, that person must hold the Admin or Billing role. One role alone isn't enough.

Lacking a Console organization won't block you. You can create one ahead of time at platform.claude.com, or create it while you go through the claim flow.